# Design note: three settings between Claude and a member's computer

In the new unified Claude experience (Chat and Cowork unified, on Enterprise plans), agentic work runs in a cloud sandbox that Anthropic manages. Local access is optional: members can link their computers through the Claude desktop app so that Claude can work with local folders, local MCP servers and applications. Three admin settings with similar-sounding purposes bear on that link, and each answers a different question.

**Which tasks can reach the linked computer?** *Computer access*, in Organization settings, decides this. With it off, web tasks, mobile tasks and scheduled tasks can't use a member's linked computer.

**Which devices may connect remotely?** *Require Trusted Devices*, also in Organization settings, makes members verify every new device before that device can connect remotely to Claude on their computer.

**May Claude use the computer through Claude Desktop?** *Computer use* is a separate capability, found in Organization settings > Capabilities. It is in beta, it is off by default, and it is rolling out to organizations gradually, so an organization may not have it yet. Admins can grant it to a role in Organization settings > Roles > Capabilities. The role grant isn't enough alone, because members also need Chat and Cowork unified. That can come from the same role or from another one.

As an illustration, an admin who wants staff to start tasks from their phones against files on their work computers leaves Computer access on and can add Require Trusted Devices so that each new phone is verified. Computer use stays off until the admin chooses to turn it on.